**Running a local project thread in `plan`, `default`, or `dontAsk` mode**

Threads from a Claude Code project (public beta) that run on your computer use auto mode, where Claude acts in the folder without asking each time. Switching to `plan`, `default`, or `dontAsk` takes two settings. The mode you want goes in `permissions.defaultMode`, either in the computer's settings or in a file you supply. Auto mode must also be off, so launch the terminal connection with a settings file:

```bash
claude remote-control --settings <file>
```

Here `<file>` is a file that sets `disableAutoMode` to `"disable"`.